Last week Chioma told Claude Code to stop asking about a database migration helper that her MCP server supplies. Today she is planning a refactor before any edits, and the question appears again.

The helper is an MCP skill, and she had chosen **Allow this version** in the terminal, which skips the prompt until the skill's files change. Plan mode is an exception. In plan mode without an ask rule or the **Restrict to Always ask** option, you see the prompt for allowed versions too. However, the skill can load without a prompt in terminal sessions where bypass is available, so plan mode alone doesn't guarantee one.

With an ask rule or **Restrict to Always ask**, Claude needs approval on every load, plan mode included. MCP skills require Claude Code v2.1.331 or later, or v2.1.347 from claude.ai connectors.